**Q: Since ib-check-deck already extracts all the text, looking at the slides themselves seems optional. Can Claude skip that part?**

No, the skill says not to skip it. According to `ib-check-deck`, a skill in the Pitch Agent plugin from Anthropic's anthropics/financial-services repository, visual verification catches overlaps, overflow and contrast issues that don't show up in text extraction. It gives a further reason: "a chart with no source citation looks the same as a properly sourced one in the text dump." Extracted text feeds the skill's number-checking script, but Claude still has to run visual checks on each slide to find the problems that only appear when the slide is seen.